**Two vantage points on a Claude Code or Cowork session**

A Claude Enterprise organization can observe Cowork and Claude Code activity through two mechanisms, and each one delivers different data.

The first is the Compliance API, whose session endpoints return transcripts of local sessions (run on users' machines) and remote sessions (run in the cloud). For local sessions, Anthropic records the conversation server-side as the client's requests arrive at the Claude API. No software is added to the device, and the record contains nothing that the client was not already sending. Such a transcript shows what Claude was asked and what it returned. File and network activity surfaces only in tool calls and tool results, so a local file that the session never sent leaves no trace. Anthropic hosts the data, and you pull it over HTTPS with the Compliance Access Key you already have.

The second is OpenTelemetry logging, offered for Cowork and Claude Code. Data flows in the opposite direction: an admin configures an OTLP endpoint and content-capture settings, and records are pushed to a collector that your organization runs, along with its storage.

Both mechanisms cover the conversation itself. Local and remote transcripts include user prompts and assistant responses. OpenTelemetry carries them as well, subject to the content-capture settings.

They diverge on operational data. Host and device metadata, such as terminal type and workspace paths, comes from OpenTelemetry and is absent from local and remote sessions alike. Token usage and cost are likewise in OpenTelemetry but not in session data, although the Claude Enterprise Analytics API also supplies them. For retrieving session content, Anthropic recommends the Compliance API.